**New admin here. Claude Tag wants a Snowflake token. Where do I get one, and is it a set-and-forget thing?**

The credential is a Snowflake programmatic access token, generated for the dedicated Snowflake user you created for Claude. Open Snowsight, which is Snowflake's web interface, go to **Governance & security**, then **Users & roles**, and generate the token for that user. Snowflake's own guide is at https://docs.snowflake.com/en/user-guide/programmatic-access-tokens.

It isn't set-and-forget. By default these tokens expire after 15 days, so plan from the start to rotate the credential that the Claude Tag Snowflake connector uses. Putting the rotation on a calendar when you first connect is a simple way to stay ahead of the expiry.